How should a developer adjust thinking depth on a Claude model that offers adaptive thinking? The recommended tool is the effort parameter. Turning it down does not impose an exact cap on tokens, because effort steers behavior and does not enforce a budget. A hard enough problem still prompts some thinking at the lower levels, only in smaller amounts than the higher levels produce.